A hobbyist named Tomasz wrote a terminal viewer for his old agent chats, but printing each message dumps brackets and dictionaries instead of readable sentences.

In the Claude Agent SDK for Python (v0.1.51 or later), `get_session_messages()` returns `SessionMessage` objects whose `message` dict has a `content` field. To display it, treat `content` as a list of blocks, keep the dict blocks whose `type` is `"text"` and join their text. The result can be an empty string for some messages, both user and assistant, so the viewer should handle blanks. This version skips them:

```python
from claude_agent_sdk import get_session_messages

def print_chat(session_id: str, project_dir: str) -> None:
    for m in get_session_messages(session_id, directory=project_dir):
        text_parts = [
            b.get("text", "")
            for b in m.message.get("content", [])
            if isinstance(b, dict) and b.get("type") == "text"
        ]
        text = " ".join(text_parts).strip()
        if text:
            print(f"[{m.type:>9}] {text[:100]}")
```